**Q: Cloud provider, no Enterprise Admin Console sign-in. Code Mode in Claude Code fails with "couldn't read your organization's settings or policy." Any fix that doesn't involve my admin opening the firewall?**

Yes. Your setup has an alternative to asking an administrator to allow `api.anthropic.com`. Unset your Anthropic API key and log out:

```bash
unset ANTHROPIC_API_KEY
claude auth logout
```

Before you run it, know that `claude auth logout` also removes saved MCP server logins and plugin secrets. Start a new session afterward to try Code Mode again, the experimental feature where Claude makes tool calls through JavaScript it writes.

This route is meant for cloud provider users who don't use the Enterprise Admin Console sign-in. Anyone whose Admin Console sign-in ended should run `claude auth login` and select their organization.